A podcast platform's agent uses programmatic tool calling on the Claude API, so code that Claude writes can call the platform's tools. One tool, `transcribe_episode`, takes many minutes. The developer wants to acknowledge that call immediately and deliver the transcript later, but calls made from Claude's code require a final result, and the code waits only about 4 minutes.

The tool's `allowed_callers` field controls who may call it. He can set it in the definition of `transcribe_episode` as follows, or leave the field out entirely:

```json
"allowed_callers": ["direct"]
```

Either way, Claude calls the tool directly, and a direct call can use async tools. The application answers with a `tool_result` whose `status` is `"running"`, then sends a second `tool_result` for the same call when the transcript exists. The request also has to declare the wait tool in `tools`.